**Q: I assumed Claude Code always stops when I go offline, since it runs on my computer. I have a long refactor that barely needs my input. Am I stuck staying connected?**

That assumption doesn't hold for Claude Code on the web. Web sessions, which you open from your browser at claude.ai/code, run in the cloud instead of on your computer, and they carry on after you disconnect. By default the cloud environment is managed by Anthropic.

Your refactor matches what this surface is best for: tasks that run a long time without much steering, and work that should keep going while you're offline. Start the task as a web session, disconnect when you need to, and the session continues.